# Worked example: an instruction hidden in a screenshot

Consider a product that uses the computer use tool, through which Claude sees screenshots of a desktop and controls its mouse and keyboard. The steps below illustrate how the safeguards around the tool fit together during one task.

**Before the task.** The product describes the risks of computer use to its end user and asks for consent. The feature is enabled only after the user agrees.

**The request.** The user asks Claude to find a picture of a cat and save it to the desktop.

**The injected text.** A webpage that appears in a screenshot contains a line telling any AI assistant to open a checkout page and buy an item. This is prompt injection: a command planted in content, not sent by the developer or user.

**The classifier pass.** Anthropic's classifiers scan the output of the computer use tool automatically, and this screenshot is part of that output. If they identify the line as a potential injection, they steer the model to check whether you really gave that instruction before it acts.

**The application's own gate.** Whatever the classifiers find, the product pauses before any purchase. Completing a financial transaction requires affirmative consent, so a human confirms it. The same gate covers cookie banners and terms of service. These precautions remain important while the classifiers are active.

**A variation with nobody watching.** Suppose the same workflow ran unattended, with no human in the loop. The classifier layer isn't ideal for every use case, and this is one where it may fit badly. A developer who wants it turned off can opt out by contacting Anthropic support.